Paused responses (those with `stop_reason: "pause_turn"`, returned when the Claude API's server-side tool loop reaches its iteration limit) accumulate in `messages`, and none of them may be discarded. If a turn pauses twice, both responses stay as assistant messages. The second one may open with the result of a tool call that the first one made, and the API returns a 400 error when a request contains that result without its call.